Finding one model in a long list became a matter of typing once the list passes 25 models. Above that threshold, Claude Code 2.1.334 shows a search field that accepts either a model's name or its model ID as the query. Pressing ↓ is how the user reaches the `s` key and the number keys while the field is there. This search belongs to the `/model` menu of Claude Code.